Mei, a freelance web developer, had tuned how her coding agent handles permissions automatically and saved that configuration in a local settings file inside a client's repository. After a July update, her tuning seemed to have no effect at all.

She was configuring auto mode in Claude Code, the mode that relies on a permission classifier, through the `autoMode` setting. Claude Code 2.1.207 (July 11, 2026) changed auto mode so that it no longer read `autoMode` from `.claude/settings.local.json`, the file that resides in the repository. The place for the setting is `~/.claude/settings.json`, in her home directory.

Her fix is a move between two files. She cuts the `autoMode` entry out of the project's `.claude/settings.local.json` and adds it to `~/.claude/settings.json`, where auto mode picks it up.